**Q: All our MCP servers sit behind one shared gateway host. If I put just the hostname in the plugin server allowlist for Claude Desktop on 3P, what does that match?**

Everything on that host. In `allowedPluginMcpServers` and `deniedPluginMcpServers`, the two Claude Desktop on 3P (third-party) settings that choose which plugin-provided remote MCP servers sessions connect to, an entry without a path covers the whole host. With a shared gateway, a host-only entry in the allow list therefore takes in every server behind it, and a host-only entry in the deny list keeps them all out. To single out individual servers on a gateway that many servers share, enter each server's whole address, path included, as its own entry.